**Need exact commands: SMTP password into the Secret for self-hosted Claude Managed Agents on Kubernetes, nothing left in history.**

Run this line alone, type the password, and press Enter:

```bash
IFS= read -rs SMTP_PASSWORD
```

Next, patch the Secret and clear the variable:

```bash
[ -n "$SMTP_PASSWORD" ] && printf '{"data":{"CMA_MAIL__PASSWORD":"%s"}}' "$(printf %s "$SMTP_PASSWORD" | base64 | tr -d '\n')" \
 | kubectl -n cma-server patch secret cma-server-keys --type merge --patch-file /dev/stdin
unset SMTP_PASSWORD
```

Success prints `patched`, and the other keys in the Secret stay as they were. Swap `cma-server-keys` for the value of `server.secretName` if you've set it. A values file with `earlierNames: true` needs the earlier object and command names instead. Restart the server afterward to finish the email setup.